# Worked example: syncing API documentation with Claude Code Action

Suppose a developer opens a pull request that changes a TypeScript file under `src/routes`. In a repository using the Documentation Sync on API Changes workflow from the Claude Code Action solutions guide (`docs/solutions.md` in `anthropics/claude-code-action`), that pull request starts a job whose purpose is to keep the docs current with the API code.

**The trigger matches.** The workflow listens for `pull_request` events of type `opened` and `synchronize`, the latter meaning new commits. A `paths` filter narrows it to two patterns:

```yaml
on:
  pull_request:
    types: [opened, synchronize]
    paths:
      - "src/api/**/*.ts"
      - "src/routes/**/*.ts"
```

**The branch is checked out with write access.** Because documentation updates get committed, the job holds write permissions and checks out the pull request's own branch:

```yaml
permissions:
  contents: write
  pull-requests: write
  id-token: write
steps:
  - uses: actions/checkout@v6
    with:
      ref: ${{ github.event.pull_request.head.ref }}
      fetch-depth: 0
```

**Claude receives its instructions.** The example prompt asks Claude to do four things: review the API changes in src/api and src/routes, document any new or changed endpoints in API.md, make sure the OpenAPI spec is updated if that is needed, and refresh the example requests and responses. It specifies standard REST API documentation format and tells Claude to commit any documentation updates to the PR branch.

**The tools cover editing and committing.** File operations come from `Read`, `Write` and `Edit`, and git commands come from `Bash(git:*)`:

```yaml
claude_args: |
  --allowedTools "Read,Write,Edit,Bash(git:*)"
```

The guide describes the expected result as API documentation updated automatically along with code changes.